**Q: To keep the triage tidy, may I file the odd leftover eval failures under whichever root cause is closest? This is a plateaued `/claude-api hillclimb` run.**

A: Leave them unfiled. The five buckets for a stalled hill-climb of a Claude-powered app are artifact gap, grader disagreement, harness/infra, structural and variance, and each one triggers a particular fix. A failure that matches none of them is itself a signal: the artifact you've been tuning may not be the bottleneck for that slice of cases. Forcing it into the nearest bucket hides that signal. Report those failures as unclassified and offer to change the target, while the clusters that did fit a bucket get their own fixes.